# One tfcompat Run, Step by Step

The `tfcompat` tool in anthropics/terraform-provider-anthropic checks whether a provider built from checkout NEW treats anything worse than one built from checkout OLD. Its work falls into five steps.

**Host.** The two providers are started behind relays. Because a relay answers `ConfigureProvider` itself, no traffic goes to the network.

**Search.** Working from OLD's schema, the tool proposes configurations and keeps the ones OLD accepts. It continues until two conditions hold: every path is set in some configuration, and every optional path is absent from some configuration. Candidate values come from three places. The first is attribute descriptions, from which it takes quoted literals, numbers, `Available values`, and file paths. The second is OLD's own error messages, and the third is a set of edge-case probes.

**Seeds.** Some provider settings are valid only in combination, with the AWS and Google Cloud settings as examples. These are read from `seeds.json`. Anyone adding a new setting of that kind should add a seed along with it.

**Stages.** OLD and NEW each run four stages. In `validate`, Terraform checks the configurations and a reference to every path. In `fresh`, it plans from no state. In `live`, it plans over existing state, both left unchanged and edited. The fourth stage is `destroy`.

**Narrow.** When a workspace changes several values, `tfcompat` keeps splitting it until the resulting finding concerns one value.